On-call engineers use a bot that saves an outage write-up as a Markdown file. Its chat messages are already short thanks to a conciseness instruction, yet the saved write-ups repeat their summary and carry sections that nobody reads.

Written files are a separate matter from conversational verbosity. Reports, Markdown documents and summaries that Claude Opus 5 writes to disk are often longer than those from prior models. Any product that includes documents authored by Claude should add explicit length calibration for them. The bot's developer puts this in the prompt alongside the existing chat instruction:

```text
Match the length of written documents to what the task needs: cover the substance, but do not pad with filler sections, redundant summaries, or boilerplate.
```

No fixed size is imposed. The instruction ties the length of each write-up to what that incident requires.